Work on documents and work on text are covered by separate tools in one translation plugin for Claude. For documents, there are `upload-document`, `get-document-status`, and `download-document`. For text, the three names are `translate-text`, `rephrase-text`, and `correct-text`. These six tools, three in each group, appear in the tool list of the DeepL plugin in the Claude marketplace.